Anthropic's hiring-screener skill, part of the small-business plugin, instructs Claude to score only what the rubric names. The rubric is the set of criteria that candidates are scored against. Details outside it, such as a gap in employment or typos in a resume, must not affect the ranking. The skill gives three reasons: several such factors are unlawful, all of them are noise, and the business owner cannot see them at work because the score looks the same either way.